Following a merger, a sports-equipment brand has two Claude setups: engineers build on a Claude Console organization, and the marketing side uses Claude Enterprise on claude.ai. The developer writing a combined headcount report wonders which admin key each half calls for.

The Admin API serves both organization types, and the kind of admin key follows the type. The Console organization can use a Console Admin API key, which begins with `sk-ant-admin...`, can be provisioned only by a member with the admin role, and travels in the `x-api-key` header or the `authorization: Bearer` header. The Enterprise organization uses an Enterprise Admin API key instead, created in claude.ai.

Her report therefore stores one credential per organization. Member data is reachable on both sides, since the members, invites, and organization info (`/v1/organizations/me`) endpoints also apply to Claude Enterprise organizations.